Marking every tool separately is unnecessary when you want the Claude API to cache tool definitions. A prompt caching breakpoint reaches backward over the whole prefix, so tools listed earlier are included once the final entry is marked. That marker is `cache_control`. Below, it sits on `get_time`, the last entry, and both tools end up cached:

```json
{
  "tools": [
    {
      "name": "get_weather",
      "description": "Get the current weather in a given location",
      "input_schema": {
        "type": "object",
        "properties": { "location": { "type": "string" } },
        "required": ["location"]
      }
    },
    {
      "name": "get_time",
      "description": "Get the current time in a given time zone",
      "input_schema": {
        "type": "object",
        "properties": { "timezone": { "type": "string" } },
        "required": ["timezone"]
      },
      "cache_control": { "type": "ephemeral" }
    }
  ]
}
```